**I tutor undergraduates and want a simple way to describe the role AI should play when they study. How does Claude Academy frame it?**

The AI Fluency for Students course on Claude Academy says AI should act as a coach or tutor, not a substitute player. A coach challenges and supports the athlete, while a substitute takes the athlete's place. The course pairs this with a second image: the student stays in the driver's seat while the AI challenges and supports them. Its stated aim is that students use AI in ways that strengthen their knowledge and critical thinking skills and do not weaken them. For your undergraduates, that means Claude or another assistant questions and tests them while they do the work.